**Cancelling and refunding a paid Claude plan from your account**

An eligible Claude subscriber cancels the plan and gets it refunded inside the support messenger, after giving a refund reason and passing an eligibility check driven by prompts. This applies to payments that are refundable under the Terms of Service. The path begins once you are logged in: your initials or name in the lower left corner open a menu containing "Get help," and that entry brings up the messenger. Press "Send us a message" and then "Accept." The option that starts the process is labeled "Claude Refund Request."